Claude Platform on AWS is the one AWS option whose Resumable Messages list includes Claude Opus 5.6 and Claude Sonnet 5.6. Resumable Messages are a Messages API beta that lets Claude finish one assistant turn over several requests, using a resumption token. The other two AWS options, Amazon Bedrock and Amazon Bedrock (bedrock-runtime), also carry the beta, but the newest Opus and Sonnet models on their lists are Claude Opus 5.5 and Claude Sonnet 5.5.